**Why last quarter's cheapest Claude API configuration may no longer win**

A new model ships, the shape of the workload shifts, or the eval set expands to cover edge cases seen in production. Any one of these events can move the tradeoff between pass rate and cost that a team settled on earlier for its Claude API application. The Claude Cookbook guide "Cost Optimization on the Claude API" (August 9, 2026) draws its conclusion from this shifting frontier and describes cost optimization as iterative.